A prompt made up mostly of a link can draw an answer or a refusal where a short label for the session was wanted. Claude Code v2.1.211 handled this by leaving the row in agent view (`claude agents`, research preview) with a name drawn from the prompt's own text. What got thrown away in that case was the session-naming reply.